**Q: When does adverse event collection stop in protocols from Anthropic's clinical trial protocol skill? Same for drugs and devices?**

It differs. Under the skill's Step 4 guidance, adverse event (AE) collection for drugs ends 30 days after the last dose. For devices it may run longer, to 90 days, 6 months or through the final visit, depending on the device type and its potential for late effects. Long-acting agents or biologics may extend the period too, and the protocol specifies the length.

Two cases reach past the 30 days. Serious adverse events continue to be collected if they are related to the intervention. And if a participant contacts the site later with a late-onset event that is potentially related to the intervention, it is reported as an AE.